**Q: Citations only ever point to PDFs, plain text or content documents, right? My code handles those three.**

Two more types can appear in the `citations` array of a `text` block in the Claude Messages API, and their fields differ from those of document citations.

A `web_search_result_location` citation has `cited_text`, `encrypted_index`, `url` and `title`. Its `title` can be null and is at most 512 characters long.

A `search_result_location` citation has `cited_text`, `search_result_index`, `source`, a nullable `title`, `start_block_index` and `end_block_index`.

Neither type has the `document_index`, `document_title` or `file_id` fields that `char_location`, `page_location` and `content_block_location` citations carry, so add a separate branch for each of the two.